You.com, the AI productivity platform that uses Claude among other large language models, recorded three results over the year before Anthropic published its customer story on the company. Revenue increased by 1000%. Lifetime queries reached 1 billion. Users reported a 15% increase in productivity, which the story also expresses as nearly 1 day of work saved per week. The productivity figure is what You.com's users themselves reported.